**Periods, receivables and payables on a Xero ledger**

To work out which dates a period covers for a business that keeps its books in Xero, Claude reads the organisation record, which states the financial year along with the base currency. Money owed to the business, sorted by age, comes from `get_aged_receivables`, narrowed under the constraint rules that apply to QuickBooks aging reports. Money the business owes comes from `get_bills`, and period revenue, expenses and net income come from `get_profit_and_loss`. This mapping belongs to the report-builder skill in Anthropic's Small Business plugin.